Client authentication must be in place before you publish a confidential client for Sign in with Claude (beta). A confidential client is an OAuth app with a back end, which authenticates with either a client secret or a signed JWT. A public client sends no credential and has nothing to set up. Whichever type you use, switch to your organization's default workspace before publishing, because the Claude Console can't send a review from any other workspace.